**Forum answer: "Can I pass only `conversation_id` to `with_options()`?"**

> My Anthropic Python SDK client records prompts in its OpenTelemetry spans. I want each chat's calls grouped in traces. Is `with_options(open_telemetry={"conversation_id": "chat_7"})` enough?

It is not enough. `with_options()` returns a copy of the client and replaces the entire `open_telemetry` option on that copy. It does not merge one key into the existing settings. Unpack `client.open_telemetry` first:

```python
from anthropic import Anthropic

client = Anthropic(open_telemetry={"traces": {"content_mode": "content"}})

message = client.with_options(
    open_telemetry={**client.open_telemetry, "conversation_id": "chat_7"}
).messages.create(
    model="claude-opus-5-6",
    max_tokens=1024,
    messages=[{"role": "user", "content": "Hello, Claude"}],
)
```

Watch the nesting. `conversation_id` and `tracer_provider` are top-level keys of the dict, whereas `content_mode` lives under `traces`. The argument's other form is `False`, which turns spans off.

Environment variables will not fill in the keys that your one-key dict drops. Setting `open_telemetry` overrides all `ANTHROPIC_OPEN_TELEMETRY*` variables, nested keys included. An omitted key takes its default, which is `metadata_only` for `content_mode`, even when `ANTHROPIC_OPEN_TELEMETRY_TRACES_CONTENT_MODE=content` is set. Other languages follow the same override rule for `openTelemetry` (TypeScript, Java, PHP), `OpenTelemetry` (C#), `option.With…()` (Go) and `.open_telemetry()` (Rust).

Reuse the same ID on every call of the chat, and look for it in `gen_ai.conversation.id`. No ID is set by default, and the option has no listed environment variable, so code has to supply it. Keep personal data and secrets out of the value, since the SDK exports it in `metadata_only` mode as well as in `content` mode.